A platform lead at a retail group oversees a parent organization and several linked subsidiaries on Claude Enterprise. She has been asking each subsidiary for its own key whenever she wants to inspect an MCP server it added.

The Get Connector endpoint of the Claude API, `GET /v1/organizations/connectors/{connector_id}`, has an optional `organization_id` query parameter for this. With a `read:org_audit` or `read:compliance_org_data` key created for all of a parent organization's linked organizations, it reads a child organization of that parent instead of the organization the key was created in. The `read:compliance_org_data` scope is accepted only while the Compliance API is enabled. Any other key may pass only its own organization's ID; another organization returns a 404.

Requests need `anthropic-beta: ce-connectors-2026-09-16`. The Connectors API is in beta for Claude Enterprise only, excluding Claude Platform (Claude Console) organizations and those with HIPAA readiness enabled.